About 43% of the companies in a typical deal flow digest can be expected to have a ready-made brand icon, according to an estimate in the funding-digest skill of S&P Global's plugin (anthropics/financial-services). Niche fintech, biotech and early-stage companies are the likelier gaps, while major tech names like Hugging Face, Mistral AI, SpaceX, Shopify, Discord, Snowflake, Databricks, Anthropic and Stripe are well represented. The figure describes the coverage of the `simple-icons` npm package.